Starting in an empty directory was the outcome, before Claude Code v2.1.228, for a self-hosted session left with no repository after the runner skipped a source. From that version on, the runner fails a session in that position. When other repositories remain, a read-only git source is simply dropped and work proceeds on the rest, whereas the source that receives the session's pushed results can't be dropped and the session fails. These rules describe how self-hosted environments, a Team and Enterprise public beta, handle a deleted branch.